A father whose daughter attends an after-school music program told the program coordinator, Luis, how much the lessons have meant to their family. Luis thinks the story would carry the December donation letter, and he wants the letter to sound like the program itself, not like a template.

The Claude Academy tutorial "Plan a year-end campaign with Claude" shows Claude Cowork handling a similar case. There, Claude drafts the appeal in the organization's own voice. The order of steps matters: Claude writes the draft only after checking that the parent featured in the story agreed to share it. If Luis asks Claude Cowork for an appeal built on the father's story, he should be ready to say whether the father has agreed to have it told, because in the tutorial's example that check comes before the drafting.